`client.Beta.Agents.New` and `client.Beta.Sessions.New` divide the work of MCP integration in Claude Managed Agents, which the Go SDK exposes under its beta namespace. The first call creates the agent, declaring the MCP server and the toolset that exposes its tools, with no authentication. The second call starts a session and attaches the vault or vaults that hold credentials for the server's URL.

```go
agent, err := client.Beta.Agents.New(ctx, anthropic.BetaAgentNewParams{
    Name:  "GitHub Assistant",
    Model: anthropic.BetaManagedAgentsModelConfigParams{ID: "claude-opus-5-6"},
    MCPServers: []anthropic.BetaManagedAgentsURLMCPServerParams{{
        Name: "github",
        URL:  "https://api.githubcopilot.com/mcp/",
    }},
    Tools: []anthropic.BetaAgentNewParamsToolUnion{
        {OfMCPToolset: &anthropic.BetaManagedAgentsMCPToolsetParams{MCPServerName: "github"}},
    },
})
if err != nil {
    panic(err)
}

session, err := client.Beta.Sessions.New(ctx, anthropic.BetaSessionNewParams{
    Agent:         anthropic.BetaSessionNewParamsAgentUnion{OfString: anthropic.String(agent.ID)},
    EnvironmentID: environment.ID,
    VaultIDs:      []string{vault.ID},
})
if err != nil {
    panic(err)
}
```